**Before we plan upgrades: which Claude models still take a fixed thinking budget from the Go SDK, and which reject it?**

The Anthropic Go SDK helper for a fixed budget is `ThinkingConfigParamOfEnabled(budgetTokens)`, and newer models have moved away from it:

- **Removed:** Fable 5, 5.1 and 5.2, Mythos 5, 5.1 and 5.2, Opus 4.7 and later, and Sonnet 5 and later. Sending it to these models returns a 400 error.
- **Deprecated:** Opus 4.6 and Sonnet 4.6.

All of the models in both groups should use adaptive thinking, where Claude decides when and how much to think:

```go
adaptive := anthropic.ThinkingConfigAdaptiveParam{Display: anthropic.ThinkingConfigAdaptiveDisplaySummarized}

// inside anthropic.MessageNewParams:
Thinking: anthropic.ThinkingConfigParamUnion{OfAdaptive: &adaptive},
```

The budget helper remains the way to enable thinking on models older than 4.6.